**A teammate worries that code Claude runs could wander around the host machine's disk. What are the actual boundaries?**

Claude's code execution tool draws three lines around each container.

Isolation comes first: the sandbox is fully separated from the host system and from other containers. File access is the second: code can reach only the workspace directory. The third is scoping: a container is tied to the workspace of the request, the same way the Files API is scoped.

On top of those, internet access is completely disabled and outbound network requests aren't allowed. If you also give Claude a client-provided tool that runs code, such as a Bash tool, that tool runs in a separate environment you control, outside this sandbox.